# Troubleshooting: attributes missing from Office agent spans on Bedrock, Vertex AI or a gateway

**Symptom.** Your custom OpenTelemetry collector receives Office agent traces from a direct-provider deployment (Amazon Bedrock, Google Vertex AI or a gateway). Prompts, tool inputs and outputs, and document URLs are there, but some expected keys never appear, not even as nulls.

**Why keys vanish rather than show null.** Office agents omit an absent attribute from the span entirely. A query that looks for a null value will not match these spans; test for a missing key.

**Missing `mcp.*` attributes or `file.upload` spans.** This is expected. Attributes tagged [claude.ai-only] are filled in only when the user signs in with a Claude account. MCP server connections and file upload are Claude platform features, so the `file.upload` span and every `mcp.*` attribute carry that tag. On `agent.query`, the root span of each turn, this covers `mcp.configured_count`, `mcp.connected_count`, `mcp.failed_count`, `mcp.fetch_status`, `mcp.fetch_duration_ms`, `mcp.fetch_http_status` and `mcp.servers`.

**Missing user or organization fields.** Also expected. Direct-provider deployments have no Claude.ai account context, so nothing derived from the Claude.ai user or organization profile is sent. The core audit payload is still identical to Claude.ai Enterprise mode.

**Missing `cache_read_tokens` and `cache_creation_tokens`.** These live on `agent.stream`, the span for each API call to Claude, and have a different cause. The add-in always requests prompt caching, but it copies these two values from the provider's API response and drops them if the response doesn't include them. Prompt caching is available for Claude Platform. When Anthropic documented this behavior, Bedrock and Vertex AI did not yet return the fields through the client the add-in uses. Once your provider supports them, the attributes start appearing automatically.